**Q: I came across the experimental features page for Claude Code Action. Can I rely on those features in a production pipeline?**

No. The experimental features documentation of Claude Code Action, found at `docs/experimental.md` in the GitHub repository anthropics/claude-code-action, opens with this warning: "Experimental features are considered unstable and not supported for production use. They may change or be removed at any time." Three separate cautions are packed into that note. The features are treated as unstable, they carry no support for production use, and any of them can be altered or dropped at any point. That page covers automatic mode detection, meaning how the action chooses between tag mode for `@claude` interactions and agent mode for prompt-driven automation, along with tuning through the `claude_args` input.